**Q: My teammate and I typed the exact same question into our company's Claude search project and her answer cited documents that mine didn't. Bug?**

That can be normal behavior. Results in Claude's enterprise search project ("Ask Your Org," available on Team and Enterprise plans) are permission-aware, so people in the same organization don't all see the same thing. Each of you sees only the data you have permission to access in each connected system. If she can open a SharePoint document or a Slack conversation that you can't, it can appear in her results and won't appear in yours. Each user also authenticates to connected apps with their own credentials.